**Bootstrap server or MDM profile: keeping idle sessions**

A bootstrap server or an MDM profile can supply the retention keys of Claude Desktop on third-party (3P). To keep users' idle sessions, set `chatSessionRetentionDays`, `taskSessionRetentionDays`, and `codeSessionRetentionDays` to `3650`, the longest period, or leave them out, which keeps sessions until the user deletes them. If the devices use a bootstrap server, change the server's response, because the app then ignores these keys in the MDM profile. If Macs get the keys from an MDM profile and have a machine profile for the app, change the machine profile, then remove the three keys from any user profile.